**Which scope does the GitLab token need for Claude Tag?**

*Creating the token now. What do I tick? I might want Claude to only look, not change anything.*

Two scopes matter for the Claude Tag GitLab connector, and you pick one based on how much Claude should be able to do through the GitLab API:

- `read_api` gives read-only access. Choose it if Claude should look without making changes.
- `api` gives read and write access.

Since you're leaning toward look-only, grant `read_api`. If you want Claude to write to GitLab through the API, grant `api` when you create the token. Neither scope enables git operations through the connector: over HTTPS, cloning a private project or pushing to any project fails regardless.